**Q: We built a router that picks a fresh effort level for each turn of a long tutoring chat with Claude. The app leans on prompt caching, and our model lacks per-message effort. Keep the router?**

Not for individual turns. Without per-message effort, which changes the level through a `system` message while keeping the cache, your router can only change the top-level `output_config.effort` on each Messages API request. That value shapes the rendered prompt, so switching it between requests can invalidate cached prefixes from earlier turns.

For a long cached session on such a model, choose one effort level when the session begins and send that same top-level value on every request until it ends.